A platform team may want workspace memberships and Managed Agents memory stores kept in the same Terraform code. On the Claude API, the first kind needs an organization-level credential and the second needs one that acts in one workspace. If the workspace is already there, the beta `anthropics/anthropic` provider covers both through an extra block:

```hcl
provider "anthropic" {
  alias           = "admin"
  organization_id = var.organization_id
  profile         = "admin" # the organization-level profile
}
```

The ordinary, unaliased block stays in place next to it. When someone runs Terraform from a terminal, that block follows the active `ant` CLI profile, which therefore has to be the workspace login rather than the admin one.